Sixty hand-tagged emails are all the history a custom wedding invitation shop has. Its developer also knows that a "rush printing" service launches soon and will need its own queue, so any sorter built today has to change shortly.

Both constraints favor classifying tickets with Claude through the Claude API. Traditional machine learning requires massive labeled datasets before it works, while Claude's pre-trained model can classify tickets effectively with just a few dozen labeled examples. That significantly reduces data preparation time and costs.

The coming queue is the second reason. Changing an established traditional ML approach is laborious and data-intensive. Claude adapts easily to new classes or changed class definitions without extensive relabeling of training data, so the shop can start from its sixty emails and add the rush printing class when the service goes live.